The Atlassian Forge Skills plugin, a bundle of Forge-focused skills and MCP configuration in the Claude marketplace, covers scaffolding and deploying apps for Atlassian Forge. Its listing names three items under that heading: `forge create`, templates and dev spaces. Scaffolding and deployment come first among the Forge tasks that the listing attributes to the plugin.